Ingrid, a freelance developer, made a change that misbehaves, and the short error she sees tells her little. She needs more detail about what is going on while the code runs.

She is modifying Claude Code Action, from the anthropics/claude-code-action repository, and its contributing guide recommends three debugging methods. The first is to use `console.log` in development. The second is to check the GitHub Actions logs for runtime issues. The third is to run act, one of the project's prerequisites that its test script installs automatically, with the `-v` flag for verbose output:

```bash
act push -v --secret ANTHROPIC_API_KEY="$ANTHROPIC_API_KEY"
```

The command passes her Anthropic API key to act as a secret, reading it from the `ANTHROPIC_API_KEY` environment variable that contributors export during setup. The guide also says that Docker must be running before act is used.